Claude Agent in JetBrains IDEs carries no deployment overhead, according to Anthropic's customer case study on JetBrains. Developers have no separate plugins to install, no authentication flows and no standalone tools to manage. The experience is also unified: all AI assistance appears in a single chat interface, provided through JetBrains AI Assistant.